Analyst briefings and IPO roadshows eventually join a startup founder's list of duties, alongside the effort to keep the company's lean, AI-centered structural advantage. A founder in this position is moving from builder to public-facing executive, with day-to-day work turning more and more toward the company even though the product still sits at the center. Anthropic's guide "The Founder's Playbook: Building an AI-Native Startup" calls this period the Scale stage and places it after three earlier ones: Idea, MVP and Launch.